# Four Ways to Produce Slides with Claude for PowerPoint

Claude for PowerPoint is an add-in that brings Claude into PowerPoint. It is generally available on Pro, Max, Team, and Enterprise plans. Slide work in the add-in begins from one of four starting points.

**A template.** With a client or corporate template already loaded, the user describes the slides needed. Claude generates them with the correct layouts, fonts, and colors from the slide master, the part of a deck that defines its shared formatting, and it respects the template's formatting rules. A typical request is "Add an executive summary slide using the one-column content layout."

**An existing slide.** The user selects a slide and says what should change, for example "Simplify the text on this slide." Claude edits it while preserving the formatting and the surrounding context.

**A blank deck.** Given an empty presentation and a goal such as "Create a 10-slide deck walking through our market entry hypotheses," Claude builds a draft with logical structure and professional defaults. The user refines it from there.

**A list of bullets.** Bullet points can be converted into diagrams, process flows, or native PowerPoint charts. These visuals are objects that the user can edit directly, not static images.

Template awareness supports this work. Claude reads the slide master, layouts, fonts, and color scheme of the open deck and applies them both when it generates slides and when it edits them. Its aim is to keep the deck compliant with the template and to avoid introducing off-brand elements.